"How can I generate ten, fifteen, twenty slide decks in one click with high fidelity and consistency?" That was one of the questions Hebbia's finance customers were asking by July 2026, alongside how to automate more of their workflow and how to sequence more steps together. It marked a shift from two or three years before, when customers asked defensively about hallucinations and the accuracy of the math. The observation came from Divya Mehta, Hebbia's founding product manager, who tied it to her view that a shorter deal lifecycle has a massive impact on a firm's ability to compete for investments.